Halfway through a refactor, a data engineer sees Claude Code start rewriting the wrong ingestion script. The previous twenty minutes of discussion were useful, and he hesitates because he assumes that interrupting means losing them.

Pressing `Esc` in Claude Code stops Claude's current turn and keeps everything up to that point. The conversation is still there, so he can type a redirection such as "leave the loader alone, the bug is in the date parser" and continue.

One kind of work is stopped differently. Claude can delegate tasks to subagents, and the ones it starts run in the background by default so that the main conversation keeps moving. In the terminal, background subagents have their own stop shortcut, and that shortcut is what he uses if a delegated search or test run also needs to end.